`/claude-api latency-optimize`, the claude-api skill's latency workflow for Claude API projects, has six fixed ground rules:

1. A win needs the project's eval to show quality held and a measurement to show the wait fell.
2. Comparisons happen within one run.
3. "Can't tell" and "no changes recommended" are results.
4. Spending and committing each need their own yes.
5. Changeable facts come from freshly fetched pages.
6. Seconds, quality and cost are reported together.

The user decides scope, depth, check-in frequency, answer form and stopping point, and the work fits how the project already tests and measures.